**`data` came back empty from Claude's cost analytics, with no error. So we spent nothing, right?**

Don't conclude that yet. The Usage and Cost Analytics API (beta) returns empty results for several other reasons. Look first at `data_refreshed_at`, the field that marks where complete data ends. An empty `data` with `data_refreshed_at: null` is what you see when nothing has landed yet for any part of the range.

Next, review your filters. An ID the API doesn't recognize, or a typo in a `models[]` value, matches no rows and raises no error. Claude Enterprise organizations have one more case: filtering on `api_key_id`, `workspace_id` or `service_tier` matches nothing there either. Rerun the query without filters to see whether one of them caused the empty result.